The LaTeX default applies to three kinds of content in Claude's latest models: mathematical expressions, equations and technical explanations. LaTeX is a markup notation for math, the kind that writes a fraction as `\frac{}{}`. These models use it without being asked. An application built on the Claude API that prefers plain text has to opt out, and the way to do that is to add instructions to the prompt stating that responses should be plain text only.